A contractor on a benefits modernization team logs in successfully, and the tool quits a moment later with `Cloud gateway <address> refused managed settings for this account (403): Claude Code may not be enabled for your organization`.

In Claude for Government, this exit, at start or right after sign-in, means that the **Claude Code** switch is off at a level that applies to the user: the tenant, the organization, or a directory group. Claude Code is in early access there, and the switch is off by default.

An administrator opens the **Config** page and turns on the **Claude Code** switch under Product availability at the level that has it off. At the tenant level there is an alternative: **Reset to default** lets each organization's own switch decide. Once the switch is changed, the contractor starts Claude Code again.